Switching from Claude's web app to the desktop app, a mobile app, or Claude Code does not change retention coverage when the account is a consumer one. In each case legacy zero data retention (Legacy ZDR) does not apply. Claude Code is covered by Legacy ZDR when used with API keys from a Commercial organization, which is distinct from a consumer Claude account. The excluded consumer plans are Claude Free, Claude Pro, Claude Max, and Claude Ultra.